When one part of a repository needs extra review checks, such as the code under `services/billing/`, those checks can live next to the code. On a protected branch, Code Review in Claude Code accepts a file like `services/billing/REVIEW.md`, whose checks cover changes under that directory and add to the `REVIEW.md` at the repository root. Most subdirectories can hold one, but some are skipped. Make sure the default branch is protected before depending on a subdirectory file.